A 20% increase in support cases handled is one of the results reported in Anthropic's customer story about the automotive AI company Impel. The gain is attributed to triage agents that do two jobs for support reps: they compare each open case with the history of the account it belongs to, and they write a draft of the resolution notes. Impel, which sells vertical AI solutions to car dealers and OEMs, built these agents on Claude.